# Walkthrough: rebuilding `messages` for a language-tutor bot in Python

A tutoring bot on the Claude API sent its first 30 messages for on-demand compaction (beta `compact-2026-09-04`). Message 12 was a `role: "system"` instruction to answer only in Spanish, and message 20 set a per-message effort level. Two more messages were appended while the summary ran. Now the signed `compaction` block is back and the learner has typed again.

```python
kept = history[30:]  # appended since the compaction request

messages = [
    {"role": "assistant", "content": [compaction_block]},
    *kept,
    {"role": "user", "content": "Can we practise the past tense?"},
    {"role": "system", "content": "Answer only in Spanish."},
]
```

This request adopts the block: it is the first one after the block arrived, it omits precisely the 30 messages that were sent for compaction, and the block leads. The two kept messages stay whole, and their thinking keeps verifying.

The Spanish instruction is repeated because adoption switches off three things found in the summarized range: text instructions in `role: "system"` messages, `tool_addition` / `tool_removal` blocks (unless the block has a `tool_changes` field), and a per-message effort level. Had the bot added a dictionary tool there and received a block without `tool_changes`, that addition would be re-declared in the same closing system message.

Position matters. The system message comes directly after the new `user` turn, which itself follows the kept turns, and it remains in that spot on later requests. Placed between the block and `kept`, it would break the kept turns' thinking.

As for message 20, its effort level no longer applies. Until another message sets one, the bot runs at the top-level `output_config.effort`, or at the model's default when the request sets none.